A reporting script that Omar wrote for his game studio crashes when it tries to loop over model names for the web search row. Later, a friend at another company runs the same script and sees a different set of names.

Both observations match how List Organization Rate Limits (`GET /v1/organizations/rate_limits`, in the Claude API's beta organization API) fills the `models` field. For a model-family entry, `models` lists the model names that the entry's limits apply to, aliases included. Whenever `group.type` is anything other than `"model_group"`, the field is `null`, which explains the crash. Omar adds a null check before looping.

The mismatch with his friend's output is also expected. The list covers the models that an organization has access to, so it can differ between organizations. Omar should read it from his own response rather than copy someone else's.